A BI developer reuses one chart template for skills, plugins and artifacts, with a column for each of five products. On the plugin chart the chat and Office columns are always empty, and on the artifact chart Office never fills in. He suspects a broken join.

The gaps come from the Claude Enterprise analytics endpoints themselves. The product names are `chat`, `claude_code`, `cowork`, `office_agent` and `chat_cowork_unified` (Chat and Cowork unified), but not all occur everywhere. On `/plugins`, only `cowork`, `claude_code` and `chat_cowork_unified` occur, because those are the only surfaces with plugin attribution. On `/artifacts`, only `chat`, `claude_code`, `cowork` and `chat_cowork_unified` occur, since those are the surfaces that create artifacts.

His plugin chart needs three columns and his artifact chart four. The skills endpoint, `/v1/organizations/analytics/skills`, is where all five names are listed as possible values.